**A small tool that works right beside the chat**

Dana paints houses and redoes the same sum on the back of an envelope for every job: wall area, number of coats, cans to buy. She wants something that takes her measurements and returns a total, and a description of the arithmetic won't do.

What fits is an artifact in Claude. An artifact is the work product itself, made in the conversation and opened beside the chat. Several kinds of artifact have their own editors, such as Claude Slides for decks and Claude Docs for documents. Anything else becomes an interactive artifact, a category that covers planners, calculators and small tools.

Dana can write, "Build me a paint calculator that takes wall dimensions and number of coats." Claude builds it, and she uses it right there. To add a field for ceilings, she asks Claude to change it.